**`allowed_hosts` as a route to MCP servers**

`allowed_hosts` is the list of reachable hosts in a Claude Managed Agents environment with `limited` networking. It can also admit the MCP servers that an agent declares: list the domain of every one of them, and `allow_mcp_servers: true` is not required. The two approaches are alternatives. The list has to cover all declared servers, because otherwise session creation fails with a 400 naming the hosts that were blocked.